Fifteen seconds of recently sent text is what lets the Claude Code iMessage plugin recognize its own replies. When a user texts themselves, the Messages database `chat.db` marks both the user's input and the server's replies as from-me, so that marker cannot distinguish them, and the server matches messages against this short window instead. As for knowing which addresses belong to the user, the server works that out at boot from `message.account` and `chat.last_addressed_handle`.